Two engineering groups at a freight broker have just merged. One builds on AWS, the other on Microsoft's cloud, and they need a single model for a shared rate-negotiation assistant without either group changing providers.

Claude Fable 5.1 (`claude-fable-5-1`) can serve both. When it launched on September 1, 2026, it was available in five places:

- the Claude API
- Claude in Amazon Bedrock
- Claude Platform on AWS
- Claude Models on Google Cloud (Google managed)
- Claude in Microsoft Foundry

The AWS group can pick between Claude in Amazon Bedrock and Claude Platform on AWS, while the other group reaches the model through Claude in Microsoft Foundry. If a third team later joins from Google Cloud, or prefers to call the Claude API directly, Claude Fable 5.1 was offered there at launch too.